Editors at a magazine publisher sometimes have a Claude request blocked by the company's screening service. They keep messaging the developer to ask what went wrong, and she wants the block to explain itself.

With Inference hooks, a Claude Enterprise feature, that screening service is an AI security server that returns an allow or deny verdict to Anthropic. The verdict's `deny_reason` field carries the explanation, and it is shown to the end user when `action` is `deny`:

```json
{
  "action": "deny",
  "deny_reason": "Embargoed story titles can't be used here. Remove the title and try again."
}
```

The value is a string or null, at most 500 characters, and longer values are truncated, so the useful part belongs first. On `allow`, the field is ignored. On a file frame, the request sent when a file is checked, the reason might not reach the user.